**Q: I heard the "Detailed Review" part of the claude-cookbooks `review-pr-ci` template includes praise as well as problems. True?**

Yes. In the review template of the `review-pr-ci` command in anthropics/claude-cookbooks, "Detailed Review" is a collapsible section with four subsections, and the last one is Positive Notes, which records what was done well and asks for specifics. The other three come before it. Code Quality holds analysis of code patterns, readability and maintainability. Security covers any security considerations or concerns. Suggestions is for optional improvements that aren't blocking. The order in the template is Code Quality, Security, Suggestions, then Positive Notes, all inside a `<details>` block in the review that gets posted to GitHub.